`translate-listing` is a skill in Translate Listings for Etsy, a plugin available in the Claude marketplace. It translates an Etsy listing into one language or into several. The title, the description and the 13 tags are written the way buyers in the target language search. One case it is meant for is a seller asking to have a listing translated.